CLI sign-in is the recommended way to authenticate to the Claude API during local development. It uses `ant`, the API's command-line tool, and one command starts it:

```bash
ant auth login
```

A browser opens. On the first sign-in you pick an organization, a step that applies only if you belong to more than one, and after that you pick a workspace.